A sales operations analyst wants to rank the connectors her team uses in Cowork, but her chart lumps nearly all of them into one bar with the same generic label.

She is grouping `tool_result` events from Cowork's OpenTelemetry monitoring (Team and Enterprise plans) by `tool_name`. A tool from an MCP server, such as a connector, is recorded there as the literal `mcp_tool`. The exception is an MCP tool that replaces a built-in tool such as `Bash` and takes that tool's name.

The specific names are in `tool_parameters`, a JSON string that includes `mcp_server_name` and `mcp_tool_name` for MCP tools. She parses the string and groups by those values. When content capture, the setting for what events carry beyond metadata, doesn't include `toolDetails`, the whole attribute, both names included, can be absent.